**Getting consistent drafts from Claude in a project**

A marketer may want Claude to know what product the content is for, plan a blog's structure before drafting, keep a professional yet conversational voice and close each piece of copy with a call-to-action. Those four wishes match the usual ingredients of well-written project instructions: background on the work, the process to follow, tone and style preferences, and specific requirements. Expertise level and response style can be stated in the same place, and everything written there applies to each conversation in that Claude project.